Headless audio for a Zoom Meeting SDK bot in Docker is configured partly through one setting, `system.audio.type=default`, placed under a `[General]` heading. The Linux transcription bot guide of the Zoom plugin, in the anthropics/knowledge-work-plugins repository, writes that setting while the image is built, in a `RUN` instruction of its Dockerfile that begins with `mkdir -p ~/.config`. The destination file is `~/.config/zoomus.conf`.

```bash
mkdir -p ~/.config
echo "[General]\nsystem.audio.type=default" > ~/.config/zoomus.conf
```